Compact agent prompts can fall under a caching threshold on one Claude model and clear it on another. On October 7, 2026, the Claude Haiku 4.5 requests that went uncached in Anthropic's Claude Managed Agents test, 80% of that model's total, all held roughly 4,100 prompt tokens or less. That model begins caching at 4,096 tokens, while Claude Haiku 5.5 begins at 512. The threshold, which varies by model, is called the minimum cacheable prompt length.